Progressive disclosure is the pattern that Anthropic's create-cowork-plugin skill sets for the skills inside a plugin: a lean SKILL.md body of under 3,000 words, with detailed content placed in `references/`. The description in the frontmatter must be in the third person and contain specific trigger phrases. Skill bodies are instructions for Claude and not messages to the user, so they are written as directives about what to do.